# How Message Batch results are structured in the Claude API

A Message Batch is a group of requests that the Claude API's Message Batches API handles together. Its output is read through the Retrieve Message Batch results endpoint, `GET /v1/messages/batches/{message_batch_id}/results`. The only path parameter is `message_batch_id`, a string that holds the ID of the Message Batch. The type names below come from the beta API reference and carry the `Beta` prefix.

The endpoint streams a `.jsonl` file, a format with one JSON object per line. Every line reports the outcome of exactly one request in the batch. The return type `BetaMessageBatchIndividualResponse` therefore describes a single line. It is not the shape of the whole response.

A line has two fields. The first is `custom_id`, a string that the developer assigned to the request. The second is `result`, a `BetaMessageBatchResult`. What `result` holds depends on what happened to the request: a Message output when processing succeeded, an error response when processing failed, or the reason that processing was never attempted, such as cancellation or expiration.

The value of `result.type` tells these cases apart, and it has four possible values:

| `result.type` | Outcome |
|---|---|
| `"succeeded"` | Processing was successful. |
| `"errored"` | Processing failed. |
| `"canceled"` | Processing was not attempted because of cancellation. |
| `"expired"` | Processing was not attempted because of expiration. |

Line order carries no guarantee. The fifth line of the file does not necessarily answer the fifth request, so a reader of the file pairs each line with its request through `custom_id` and ignores position.